**Finding, updating and grouping Automox devices through Claude**

Searching for devices in Automox is reflected in two tool names, `advanced_device_search` and `create_saved_search`. Updating and removing devices appear as `batch_update_devices` and `delete_device`. Groups and zones are covered by `create_server_group`, `check_group_exclusion_status` and `create_zone`. Claude gets these tools from the official Automox MCP server, a Model Context Protocol server offered in the Claude marketplace as a Claude Desktop Extension.